**Q: I gave Claude Cowork a long job on my local files, let my laptop go to sleep over lunch, and came back to find it had stopped. I thought it ran in the background?**

Local sessions depend on the desktop app. A local Cowork session needs Claude Desktop to stay open throughout the entire task, and if the app was closed or your computer went to sleep, the session may have ended. For your next local task, leave Claude Desktop open and keep the computer awake until Claude finishes. The background behavior you were expecting belongs to Cowork sessions in the cloud, which keep running and can be opened from any device to check progress.